A documentation site's maintainer wants an agent that can use GitHub's hosted tool server, and has written down the server's address. What remains unclear is how the agent definition should refer to it.

Claude Managed Agents (beta) needs two matching pieces in `agents->create()`. `mcpServers` declares the MCP server by name and URL, and an MCP toolset in `tools` points at it. In the Claude PHP SDK, both classes are in `Anthropic\Beta\Agents`:

```php
use Anthropic\Beta\Agents\BetaManagedAgentsMCPToolsetParams;
use Anthropic\Beta\Agents\BetaManagedAgentsURLMCPServerParams;

$agent = $client->beta->agents->create(
    name: 'Docs Helper',
    model: 'claude-opus-5-6',
    mcpServers: [
        BetaManagedAgentsURLMCPServerParams::with(
            name: 'github',
            url: 'https://api.githubcopilot.com/mcp/',
        ),
    ],
    tools: [
        BetaManagedAgentsMCPToolsetParams::with(mcpServerName: 'github'),
    ],
);
```

`mcpServerName` matches the server's `name`, here `github`. No credentials appear, because they belong in a vault that the session attaches. This code needs PHP SDK 1.0.0 or later; earlier versions require a `type:` argument on most `::with()` calls.